# Decision Guide: Message Batches API or Synchronous Messages Requests?

A developer building on Claude Platform can send Messages API requests one at a time and receive each answer immediately, or submit them together to the Message Batches API for asynchronous processing. Four questions settle the choice.

**Is someone waiting for the answer?** If so, use synchronous requests. A Message Batch usually finishes within 1 hour, but results become accessible only when all messages have completed or when 24 hours have passed, whichever happens first. A batch that has not finished processing in 24 hours expires.

**Is the volume large, and does cost matter?** Those conditions favor batching. The Message Batches API halves the cost relative to standard API prices and increases throughput. Good fits include large-scale evaluations with thousands of test cases, moderation of user-generated content, summaries or insights over large datasets, and bulk writing such as product descriptions or article summaries.

**Does the design depend on streaming or Fast mode?** Neither works in a batch. A batched request with `stream: true` returns a validation error, because batch results arrive as a single file. The `speed` parameter, which controls Fast mode, is rejected in the same way: it tunes synchronous latency, and asynchronous processing has no use for that.

**Must the workload run under zero data retention (ZDR)?** The Message Batches API is not eligible for ZDR. Asynchronous processing requires storage, and the data is retained for 29 days.

A high-volume job that can wait, needs no stream and has no ZDR requirement belongs in a batch.